**Is Claude Fable access through AWS AI Factories the same everywhere?**

*Question:* We get Claude via AWS AI Factories. I've been assuming that Claude Fable models are open to every AI Factories customer no matter where they're located. Is that right?

*Answer:* No, that assumption doesn't hold. For Claude via AWS AI Factories, access to Claude Fable models varies by geography, so what a customer in one location can use may differ from what a customer elsewhere can use. To learn what applies to you, contact your Anthropic account team, which can give you the details on Claude Fable access for your geography. Ask them before you plan a project that depends on a Claude Fable model through AWS AI Factories.